The dashboard for a home-repair advice chatbot shows plumbing questions scoring lowest of all categories. Its developer, who built it on the Claude API, is about to paste more plumbing knowledge into the prompt on the strength of that one bar chart.

The `/claude-api hillclimb` workflow, which improves a Claude-powered app round by round against a fixed eval (a scored set of test cases), asks for something else first. Effective hill-climbing depends on reading the actual transcripts rather than pattern-matching on summary statistics. A transcript is the record of what was asked and what the app did in one case.

Suppose the failing plumbing transcripts show correct advice that skips the step of shutting off the water. Extra plumbing facts would not fix that, and the category average could not have revealed it. The next change should come from what those transcripts show.